Routine work fills the day for a restaurant-review reply drafter, and its owner dreads testing every Claude model at every effort level to trim API spend.

A model × effort walk avoids the full grid. Each cell pairs a model tier with an effort level, and it passes if it clears a quality floor set before the first round. Replayed on a measured ordinary-workload eval, the walk reached the eventual winner in two cells. The entry cell, the highest cost-plausible new-generation tier at low effort, passed. The tier below also passed at low effort once the prompt was clean, and it was the winner; under surviving prompt cruft it had failed. The walk then probed one tier further down.

For the reply drafter, that means entering at low effort, stepping down a tier after each pass, and keeping the prompt clean. The measured path shows a shape to expect, not a guarantee.